**I assume Claude can still write a 3P update if I haven't connected Slack or Drive and just paste in my notes. True?**

True. The 3P updates guide in the internal-comms skill of Anthropic's anthropics/skills repository covers this case. When Claude has no access to sources such as Slack, Google Drive, email or calendar, it can ask you what the update should cover. If you hand over the content directly, the job is mostly putting it into the Progress, Plans, Problems format. One thing is needed either way: the guide tells Claude to make sure it knows the team name before writing, and to ask you explicitly if the name was not given.